# Design Note: Schemas and Prompts for Claude Agent SDK Structured Outputs

**Context.** An agent built on the Claude Agent SDK (TypeScript or Python) reads documents with its tools and returns contact details as JSON validated against a JSON Schema. This note records design choices that reduce structured output errors.

**Choice of product.** Agent SDK structured outputs return validated JSON after multi-turn tool use, and the tools can include custom tools that the agent calls during execution. A single-turn request that needs no tools can use API Structured Outputs, the feature offered directly through the Claude API. This workload depends on tool calls, so the Agent SDK fits.

**Required fields follow the task.** A document may name a person without giving an email address. Whenever the task might lack information that the schema asks for, the affected fields become optional, which means they stay out of the `required` array:

```json
{
  "type": "object",
  "properties": {
    "name": { "type": "string" },
    "email": { "type": "string" }
  },
  "required": ["name"]
}
```

With this shape, an answer that contains only `name` still matches the schema.

**The schema stays focused.** The first version is flat and has two properties. Schemas with deep nesting and long lists of required fields are harder for the agent to satisfy, so the design starts simple. Nested objects or further fields get added when the application needs them.

**The prompt is explicit.** Ambiguity in a prompt makes it harder for the agent to work out what it should return. The prompt therefore says which document to read and that the goal is to extract contact info, so the request and the schema describe the same result.